**Side by side: synchronous Messages API and Message Batches API on Claude Haiku 5.5**

Price and output ceiling both change when Claude Haiku 5.5 requests move from the synchronous Messages API to the Message Batches API. Batch requests are 50% off on input tokens and on output tokens. MTok means one million tokens.

| | Synchronous | Batch |
| :-- | :-- | :-- |
| Input / output, prompts up to 100,000 tokens | $0.10 / $0.50 per MTok | $0.05 / $0.25 per MTok |
| Input / output, prompts over 100,000 tokens | $0.50 / $2.50 per MTok | $0.25 / $1.25 per MTok |
| Max output | 128K tokens | up to 300k tokens with a beta header |

Consider 1,000 survey analyses, each with a 20,000-token prompt and a 5,000-token reply. That is 20 MTok of input ($2) and 5 MTok of output ($2.50), or $4.50 synchronously and $2.25 in a batch.

Now take 100 log reviews with 150,000-token prompts and 2,000-token replies. These fall in the upper tier: 15 MTok of input costs $7.50 and 0.2 MTok of output costs $0.50. The $8 total halves to $4 in a batch.

The 300k ceiling is a beta feature that needs the `output-300k-2026-03-24` beta header on the Message Batches API. Besides Claude Haiku 5.5, it is supported by Claude Opus 5.5, Claude Opus 5, Claude Opus 4.8, Claude Opus 4.7, Claude Opus 4.6, Claude Sonnet 5.5, Claude Sonnet 5, and Claude Sonnet 4.6.